**Q: My scheduled task in Cowork reads web pages. Are there limits on which addresses it can fetch, and what should I put in the instructions?**

There is a limit in some modes. Claude Desktop v4.29.0 (2026-10-27) changed web fetch in Cowork scheduled tasks to need a URL from one of three places: named in the task's instructions, found by search, or found by an earlier fetch. If the task must read a specific page, write that page's URL in the instructions.

The requirement holds outside Auto and Skip all approvals modes, so it wasn't introduced for tasks in those two modes. The change also did not apply to third-party deployments.